A litigation associate has to turn a settlement draft again. The background is scattered across court filings, three earlier versions, and an email thread with opposing counsel, and the partner will want to see exactly what changed. Claude for Microsoft 365, as Anthropic describes it for legal teams, works inside Word and gathers that kind of material: it pulls in pleadings, prior versions, and Outlook context. Claude then drafts the next turn of the document for the lawyer's review, so the associate reads it and decides what stands. Every change is tracked for the audit trail, which gives the partner a record of the edits. Anthropic's Claude for legal teams page states that a lawyer stays in charge of the work and judgment.